The claim-extraction prompt of the Clinical Trial Forecast skill (anthropics/life-sciences on GitHub) directs Claude to pull out the headline claims of a probability-of-technical-success forecast "that a skeptical reader would want checked." It lists five groups: every bottom-line, summary or thesis bullet; every issue heading that asserts a fact; every quantitative fact carrying a recommendation or an estimate; every stated simulation parameter value with its justification, if the report has a model; and every recommendation.